Suppose a scheduled task runs on `eu.anthropic.claude-opus-5` and the provider reports that the model is overloaded. Claude Desktop on third-party (3P), from version 20.10192.0, continues the run on another model, and every candidate must carry the same `eu.anthropic.` prefix, which marks the region or gateway route. Had the task been on a `global.anthropic.` model, any ID in the administrator's `inferenceModels` list could take over. This is the region rule for overload switching, which also applies to project chats and to the other chats and tasks in their projects, while work elsewhere stays on its model.